**Gateway SSO IdP (OIDC)** is the group of fields in Claude Desktop's third-party inference configuration that describes the identity provider for gateway single sign-on. With Microsoft Entra ID, **Client ID** takes the Application (client) ID, and **Issuer URL** takes `https://login.microsoftonline.com/YOUR_TENANT_ID/v2.0` with the Directory (tenant) ID filled in. **Scopes** stays empty for the default, and **Redirect port** stays empty too. Clicking **Test connection** can open the browser for the sign-in.